An administrator who prefers a web interface can create a tracing destination in the Claude Console, while one who prefers automation can add it through the Admin API. Both actions switch on the same thing, OpenTelemetry API tracing for Claude. The person doing it must hold the Admin permission, and the platform in use must be Claude Platform on AWS, Claude Models on Google Cloud (Anthropic managed), or the Claude API.